`semrush-backlink-gap` belongs to the Semrush Skills - Automations.app plugin in the Claude marketplace. The plugin's listing gives it two tasks: planning a Semrush Backlink Gap analysis, and manually qualifying relevant referring domains, meaning sites that backlinks come from. That qualification happens "outside automated outreach", in the listing's words.